**Q: After a show wraps up, how would I get at my recordings and saved files through Restream in Claude?**

Three tools in the Restream plugin for Claude deal with recordings and stored files. The tool list_user_recordings lists a user's recordings, and get_recording_download_url returns a URL for downloading a recording. For stored files, list_user_storage_files lists the files in a user's storage. These tools appear on Restream's Claude marketplace listing, which also says that event recordings and stored videos can be turned into shareable clips, so the same kinds of material can feed the plugin's clip features.